**`<claude-code-hint />` prompts and session type**

The `<claude-code-hint />` tag, a CLI's request that Claude Code offer its official-marketplace plugin, leads to an install prompt only in interactive terminal sessions. Three contexts are excluded: `claude -p` runs, subagent runs and hook command output. In each of them Claude Code strips the tag and shows no prompt.